**Memory plus tool search on the same Java client**

*Hey! I'm adding two built-in Claude tools this sprint, memory and regex tool search. Do I need two client paths or two packages, and are the builders alike?*

One path and one package cover both. They are non-beta tools in `com.anthropic.models.messages` of the Anthropic Java SDK, used with `client.messages()`. The builders differ in a single call:

```java
// memory: nothing to set
.addTool(MemoryTool20250818.builder().build())

// regex tool search: set the type
.addTool(ToolSearchToolRegex20251119.builder()
    .type(ToolSearchToolRegex20251119.Type.TOOL_SEARCH_TOOL_REGEX_20251119)
    .build())
```

`MemoryTool20250818` goes straight from `builder()` to `build()`. `ToolSearchToolRegex20251119` takes a `.type(...)` call in between, with the constant from its own nested `Type`. Each tool is attached with `.addTool(...)` on the non-beta `MessageCreateParams` builder.